Mei leads a game studio's tools team. She wants Claude's coding sessions to stay inside the project folders, and so far her only control is a wiki note asking developers not to open anything else.

Her studio uses Code, the embedded Claude Code interface in Claude Desktop on third-party (3P), which has two configuration keys for folder limits. With `allowedWorkspaceFolders`, an administrator lists the folders that Claude works in. With `blockReadsOutsideWorkingDirectories`, the administrator limits reads. Both are set where the devices get their configuration.

Mei should know two conditions. Folder limits reach shell commands through a sandbox, and shell commands run unsandboxed on Windows devices and on some other machines and configurations. The sandbox's folder limits are also supplied as managed policy, which Claude Code ignores by default when a session has Claude Code's own managed settings, unless the two policies are merged.